**What to do before developers get a newer Claude Code release**

Suppose an organization sends its Claude Code traffic through an LLM gateway, which relays requests to a model provider, and a newer release is available. The administrator should first read what the changelog says about that release, then run the release against the gateway as a test. Only after both does the administrator move the limit that holds developers at their current version. That limit is the version pin: `requiredMaximumVersion`, or `DISABLE_UPDATES` for organizations with their own distribution channel.